`stderr=subprocess.STDOUT` is one of the arguments that Anthropic's sample Python session for the Claude API bash tool passes to `subprocess.Popen` when it starts the long-lived shell. It interleaves standard error with standard output, in order. As a result, an error message shows up at the point where it occurred within the text your application returns to Claude. The two related arguments are:

```python
stdout=subprocess.PIPE,
stderr=subprocess.STDOUT,  # interleave errors with output, in order
```